**Briefing: importing versus porting the commerce-agents packages**

The `/scaffold-commerce-agent` command in the commerce-builder plugin treats Python differently from every other language when it builds on `anthropics/commerce-agents`.

A Python project imports the prompt, tools, gates and executor. The reference's root `requirements.txt`, installed with `pip install -r requirements.txt`, provides seven packages and their pinned dependencies. The project then pins `commerce-common` and the role's `core` and runtime directories through `git+https://github.com/anthropics/commerce-agents@<ref>#subdirectory=<PACKAGE_DIR>` or vendors them; editable paths are ruled out. What it writes or keeps itself is the backend subclass, the config, a copy of `skills/`, `evals/`, `tests/` and a shell, and it builds `ShoppingAgent` or `MerchantAgent` with `backend=`, `skills_dir=` or `skills=`, `config=`, `client=` and `memory_store=`.

Another language ports the packages module by module with the names unchanged. An unprefixed file below is the role's own:

```
<agent>/
  config, prompt        config.py, prompt.py, commerce_common/prompt_assembly.py
  backend               backend.py
  tools                 tools/registry.py, in the same order
  fencing               commerce_common/fencing.py, fencing.py
  gates                 gates.py
  presentation          commerce_common/presentation.py, enrichment.py
  executor, streaming   commerce_common/execution.py, commerce_common/streaming.py, executor.py
  changes               changes.py (merchant agent)
skills/  evals/  tests/
```

Tests travel with the port: `test_prompt.py` and `test_gates.py` from the role's `core/tests/` (their fixtures are in the repo-root `conftest.py`), `commerce-common/tests/test_fencing.py`, and `FakeClient` from `commerce-common/commerce_common/testing.py`. The port also settles whether it emits `ui_partial`, which involves `parse_partial_json` in `streaming.py`.

Imported or ported, the plan the user approves lists the gates: fencing, provenance, caps and the prompt-stability test for either role, plus guardrails, host approval and the approval surface for a merchant agent.